**`fallbacks` on a request that carries a credit token**

`fallbacks` must not be set on a retry that sends a token from Claude's fallback credit beta (`fallback-credit-2026-07-01`). If the retry includes both, the API returns a 400 `invalid_request_error` with this message:

```text
fallback_credit_token: cannot be combined with `fallbacks`
```

The fix is a single edit: remove `fallbacks` from the retry and send it again.